Claude Opus 5.6 might ignore a mid-conversation `role: "system"` message (an operator instruction inside `messages[]` of a Claude API request) when the message follows tool results and does not say where it came from. The remedy is to open the application's own text with a line that names its origin, then give the instruction.

```json
{"role": "system", "content": "This app received the following while you were working. Terse mode enabled - keep responses under 40 words."}
```